Reading a competitor analysis for a company whose board she sits on, a retired pharmacologist sees that some programs get a few lines and others little more than a listing. She asks why.

The asset-comps skill in Anthropic's anthropics/life-sciences repository ties research depth to a threat level from 1 to 4, with 1 the highest priority. Level 3 is for awareness and gets brief coverage. It holds Phase I programs that are not on the same target as the drug being analyzed, and early adjacent mechanism programs.

Level 4 is catalog only, listed with minimal research. It holds preclinical programs other than same-target ones, and withdrawn or failed programs. A failed program moves to Level 2 if its failure bears directly on the drug being analyzed. A preclinical program on a different target is therefore listed and little more.